**Onboarding a new Slack workspace or Enterprise Grid to Claude Tag**

Bringing another Slack workspace or an Enterprise Grid into Claude Tag involves a step that code can't perform through the Claude Tag API (beta, Claude Enterprise organizations only): the connection itself is made in claude.ai. The reverse step, disconnecting, happens there as well. If the rollout also calls for different organization-level Slack defaults, that is another claude.ai task, carried out in Claude Tag settings on the **Slack** page.